A museum's web developer fixed a stray comma in one tool description of the visitor chatbot, which runs on Claude through Vertex AI. The very next request stored everything anew, as though it had never seen the tools before.

Prompt caching, which reuses processed content across requests, matches only identical content. Changing a single character in a tool schema description, a system prompt or any other cached content invalidates that cache entry. Claude then treats the content as completely new and creates a fresh entry, reported as `cache_creation_input_tokens` in the response's usage field. Later requests that repeat the corrected text show `cache_read_input_tokens` again.

The same sensitivity guides what to mark with `cache_control`. Tool schemas and system prompts that stay stable over many requests suit caching, while text that changes frequently gains nothing from it.